Age verification systems are one of the safety measures that Anthropic suggests for products that incorporate its API(s) and that minors interact with directly. Their purpose is to ensure that only intended users can access the product. Age verification is one of four examples in a non-exhaustive list, and the organization offering the product should tailor its safety features to its own use case.